**One guest account is enough to block answers from Claude in Slack**

A single Slack guest account in a channel stops `@Claude` from answering there, as long as the organization still restricts Claude in channels with guests, which it does by default. The person asking doesn't get silence. Claude Tag, Anthropic's Claude app for Slack, replies in the channel with a notice that begins "Claude doesn't respond in channels that include guests". Seeing that wording means the cause is the channel's membership combined with the organization's guest restriction.